**Q: Registering a second OAuth app for Linked billing tests. Where do I attach the operator, and can I reuse the production one?**

Create a different service account for it. Under the Linked billing beta on Claude Platform, every OAuth app needs an operator service account of its own, so the account you choose must not already be the operator of another app. The operator is the non-human account that your back end uses to call the Claude API and bill linked customers.

After creating the service account and its federation rule, attach it in the Claude Console, which takes the Admin role:

1. Open the app's **Client authentication** tab.
2. Under **Operator service account**, select the service account.
3. Click **Save**.